The event types `user.tool_result` and `agent.tool_result` can each carry the result of a built-in tool call in the Claude Platform's beta Bedrock API. Client code should therefore handle both. The rule holds for all four operations that read events: List Events, Stream Events, List Session Thread Events and Stream Session Thread Events.